**When home directories on an SSH host can't run programs (Claude Desktop)**

Some hosts mount home directories so that programs can't run from them. That setup, a `noexec` mount, doesn't work for Claude Desktop SSH remote sessions unless the host runs Linux and the programs are preinstalled on it. The underlying rule is the home directory requirement for hosts: roughly 1 GB of disk space where the SSH user can write files and run programs. Claude Desktop runs its remote server and the Claude Code engine on the host.